**Where a Claude Code plugin describes itself**

A Claude Code plugin needs somewhere to record who wrote it and what it does, to list the values that Claude Code should ask the user for, and to say where to find a component that sits outside its default location or is written inline. All of that information goes into one JSON file, called the plugin manifest. Its filename is `plugin.json`, its directory is `.claude-plugin/` inside the plugin, and the user-prompted values appear in it under the `userConfig` key.